**Serving held sessions after a shutdown signal**

When infrastructure stops a Claude Code self-hosted runner by delivering `SIGTERM`, there are two possible outcomes. By default the runner drains. To make it continue serving the sessions it is already holding, set `--defer-shutdown-max-min`. Neither case needs `--retire-at`, which is for hosts destroyed at a known time without a signal or with too little grace to drain. Runners belong to self-hosted environments, which Team and Enterprise organizations have in public beta.